Turning on 30-day retention for a Workspace in a zero data retention organization adds to the organization's agreement with Anthropic. After "Save" is clicked on the Claude Console's Data retention page, a confirmation dialog presents terms that have to be accepted before retention starts. By accepting, the user acknowledges that the agreement is supplemented, for this Workspace, by Section F of the Service Specific Terms.